An accounting student interning at a logistics firm hears that failures in the inventory controls could let a large error reach the financial statements unnoticed. He wants to know the term for a problem that serious and the exact test for it.

The term is Material Weakness. The `sox-testing` skill in the finance plugin of Anthropic's knowledge-work-plugins repository defines it as "A deficiency (or combination) such that there is a reasonable possibility that a material misstatement will not be prevented or detected on a timely basis." The test is a reasonable possibility, and it can be met by one deficiency or by several combined. It ranks above a Significant Deficiency, which the skill describes as less severe.

The skill tells Claude to apply this definition in step 6 of its SOX testing workflow. Any such assessment should be reviewed by qualified financial professionals before use in audit documentation.